**I grouped Claude artifact activity by RBAC group, and the rows add up to more than our organization's total. Did I double count?**

The overlap comes from how groups are attributed. On the Claude API's `GET /v1/organizations/analytics/artifacts`, the optional `group_by[]` parameter breaks results out by `product`, `user_id`, `rbac_group_id`, or a combination, with at most 100 entries. Grouping by `rbac_group_id` attributes each user to every group they held at any point during the requested UTC day. A member of two groups therefore counts under both, and the rows are not an exclusive partition. Use a request without `group_by[]` for the organization-wide figures.

```bash
curl -G https://api.anthropic.com/v1/organizations/analytics/artifacts \
    -H 'anthropic-version: 2026-10-21' \
    -H "Authorization: Bearer $ANTHROPIC_API_KEY" \
    -d 'date=2026-09-01' \
    -d 'group_by[]=rbac_group_id'
```